Whiteboard is its own MCP (Model Context Protocol) surface in Zoom, with an endpoint distinct from the main Zoom MCP endpoint. For that reason, a Whiteboard-specific request is not handled by the general `zoom-mcp` skill in the Zoom plugin found in anthropics/knowledge-work-plugins. That skill passes such requests on to a dedicated one, `zoom-mcp/whiteboard`.